To let people other than admins discover a group, share with it, or see its members on Claude Enterprise, an admin has to change that group's settings, since the default keeps groups visible to admins alone. The admin opens the group and chooses who gets each of those three abilities. This is done in Organization settings > Groups.